An open-source maintainer named Ingrid gets pull requests from forks and comments from strangers every week. She would like an automated assistant to work on that incoming material and is deciding which of Anthropic's two GitHub Actions to wire in.

The Claude Code Base Action README is direct about this case. A workflow that processes untrusted input, such as issues, fork pull requests or external comments, should use `anthropics/claude-code-action` instead of `anthropics/claude-code-base-action`. The README gives three reasons: `anthropics/claude-code-action` provides actor permission checks, it restores project configuration from the base ref in PR contexts, and it is the supported path for those scenarios.

The base action, by contrast, is a thin wrapper that enforces no trust boundaries and has Claude read configuration like `CLAUDE.md` from the working directory. Ingrid's project should use `anthropics/claude-code-action`.